**`.claude/rules/` in Claude Code**

`.claude/rules/` holds a project's instructions for Claude Code split into topic files. When a rule loads depends on its frontmatter, the metadata at the top of the file. A rule with no `paths:` frontmatter loads at session start. A rule that has `paths:` loads on demand, for matching files. Like `CLAUDE.md`, rules are guidance that Claude Code doesn't enforce.